**`/loop` is missing from sessions in Claude Desktop on 3P and nobody can schedule anything. Is there an admin setting that does this?**

Those symptoms match `scheduledTasksEnabled` being off. This boolean managed-configuration key, labeled "Allow scheduled tasks" and supported since version 2.110.0, governs scheduled tasks in Claude Desktop on 3P.

Turning it off has three effects. Scheduled tasks stop running. Neither users nor Claude can create new ones. Sessions also start without Claude Code's own scheduling tools, and the `/loop` command is one of those tools. Ask whoever manages the app's configuration to check the key. Existing scheduled tasks aren't deleted while it is off, and they resume running after it is turned back on.